**Letting an edited conversation go through instead of failing**

An application that has changed an earlier message may prefer a response over a 400 error. The Claude API allows this on Claude Sonnet 5.5, where thinking blocks are bound to the conversation that produced them: it can remove the mismatched block and process the rest. The model then loses its earlier reasoning, and the response notes the removal in `input_transformations`. A Claude Cookbook test of an edited user question finished with `stop_reason=end_turn` this way. The setting, sent under the beta header `thinking-binding-controls-2026-08-01`, is `prefix_mismatch_behavior` with the value `"drop_block"`, shown here in Python:

```python
thinking = {"type": "adaptive", "block_binding": {"prefix_mismatch_behavior": "drop_block"}}
```